A homemade health-check script for a courier firm's dispatch assistant keeps reporting failure. It runs this against the proxy that fronts the firm's private tool server:

```bash
curl https://<proxy>:8080
```

and the result is `wrong version number` every time.

Nothing is broken. In MCP tunnels on Claude Platform (research preview), the proxy's listener speaks plaintext WebSocket, and the TLS session takes place inside the WebSocket stream. A client that opens port 8080 with HTTPS is asking for TLS at the outer level, where there is none, so this error is the expected outcome.

The script tests the wrong thing and tells the courier team nothing about tunnel health. To confirm that the tunnel works, the developer should send a request through it from a Managed Agent or from the Messages API.